**Q: My bot's card isn't showing up in Zoom Team Chat. Where do I look first?**

Check the JSON you are sending. According to the team-chat skill in the partner-built Zoom plugin for Claude, many issues that look like "Zoom didn't render my card" are just an invalid JSON shape. Its advice is to validate the payload before sending it.

Compare your payload with the expected layout of a message card, the card-like structure that Zoom Chatbot API messages use. `content.head` holds a title and an optional subhead, and `content.body` is an array of blocks such as `message`, `fields`, `actions` and `attachments`. The skill attributes many of these problems to shape, though it does not say all of them have that cause.